# Review notes: a gateway rollout for Code in Claude Desktop on 3P

**Proposed change.** Code sessions in Claude Desktop on third-party (3P) will get `code` settings from a Claude apps gateway. The team relies on Claude Desktop's `blockReadsOutsideWorkingDirectories`, which limits reads. The draft `code` settings omit `parentSettingsBehavior`, the key that controls whether Claude Desktop's policy values survive beside a Claude Code policy. The draft Claude Code policy includes `sandbox.filesystem.allowManagedReadPathsOnly`. Devices already carry a `managed-settings.json` file, which the draft leaves unchanged.

**Comment 1: write the value out.** In a session that gets the gateway's `code` settings, those settings are the administrator policy and `parentSettingsBehavior` is `"merge"` by default. The default matches the intent here, but the `code` settings should state it explicitly. A value of `"merge"` keeps Claude Desktop's policy values, while `"first-wins"` would drop them.

**Comment 2: cover the devices too.** A session can start without the gateway's `code` settings, and it then follows the device's settings. Add this key to the Claude Code managed settings on every device:

```json
{
  "parentSettingsBehavior": "merge"
}
```

**Comment 3: remove `sandbox.filesystem.allowManagedReadPathsOnly`.** Under `"merge"`, this key restricts the read block to Claude's file tools. When Claude Code recognizes a shell command as reading outside the working directories, the command would need approval instead of failing. Because the team depends on the block, the key has to stay out of the Claude Code policy.

**Status:** changes requested on all three points.